**If the npm install for a Claude Code plugin fails, is the whole plugin broken?**

No, the plugin still loads. When Claude Code copies a plugin into its cache, it also tries to install the Node.js packages declared in the plugin's `package.json`, so the plugin's hooks and MCP servers can load them. That automatic install can fail, for instance by running past its 60-second timeout, or be skipped, for instance because the plugin ships only a `yarn.lock`. In both cases Claude Code goes ahead and loads the plugin. What may not work are the parts that need the missing packages, such as a hook script or an MCP server that imports one of them.